**Q: Someone told me the first thing Anthropic's Austin Lau made in Claude Code was just a calculator. True?**

That's correct. Before building any marketing tools, Lau, a growth marketer at Anthropic, asked Claude Code for a very simple calculator app. His stated purpose was "just to see how it would respond." By his account in Anthropic's January 2026 article, Claude created the back end and a simplistic front end, and then told him how to run the app. The small experiment changed his perspective on what he could achieve across his work tasks. He went on to build a Figma plugin for ad variations and a Google Ads copy workflow.